For Claude Opus 4.8 to carry on with a long answer that hit its length limit, rather than write a new one, the Messages API request has to opt in to a beta. The opt-in is one required header, sent together with a `resumption` field whose type is `enabled`:

```http
anthropic-beta: resumption-2026-10-08
```

That value gates Resumable Messages, which hand the client a resumption token when a turn pauses. The feature's list of required beta headers contains only `resumption-2026-10-08`.